Compare the 13 models that Claude Models on Google Cloud (Google managed) and Microsoft Foundry (hosted on Anthropic) list for mid-conversation system messages with the 12 on Amazon Bedrock (bedrock-runtime, InvokeModel only), and a single model accounts for the gap. The feature covers `role: "system"` entries appended partway through a Messages API conversation. The missing model is also absent from the lists for Claude Platform on AWS and Microsoft Foundry (hosted on Azure). It is Claude Mythos 5.